**Q: Am I right that Zoom RTMS uses the same heartbeat numbers on both sockets, so my reply logic can look identical?**

A: Yes. The manual WebSocket example in the RTMS skill of the partner-built Zoom plugin (anthropics/knowledge-work-plugins) lists the same pair for the signaling WebSocket (control) and the media WebSocket (data). The server sends msg_type 12, `KEEP_ALIVE_REQ`, as the ping, and the client answers with msg_type 13, `KEEP_ALIVE_RESP`, as the pong. In the example, each handler replies on its own socket and echoes the timestamp it received. The media handler looks like this:

```javascript
case 12:  // KEEP_ALIVE_REQ
  const mediaWs = mediaConnections.get(streamId);
  if (mediaWs) {
    mediaWs.send(JSON.stringify({
      msg_type: 13,               // KEEP_ALIVE_RESP
      timestamp: msg.timestamp
    }));
  }
  break;
```